**What should I base my custom MCP tunnel image on when adding the forward proxy's CA? A tag like the chart version?**

Base it on the published image, pinned to the digest you verified with cosign. The Dockerfile for a Claude Enterprise MCP tunnel image uses `ARG IMAGE` and `FROM ${IMAGE}`, and you supply the reference at build time:

```bash
--build-arg IMAGE=us-docker.pkg.dev/anthropic-public-registry/images/tunnel-gateway@<gateway-digest>
--build-arg IMAGE=us-docker.pkg.dev/anthropic-public-registry/images/tunnel-client@<client-digest>
```

Use the first for a `tunnel-gateway` build and the second for a `tunnel-client` build. Two consequences follow. Your image carries no signature from Anthropic, so the signature check covers only the published base. You're also the one responsible for keeping the images you build current.